**Q: Has anyone at Runway said whether its customers are attempting bigger ideas now, and who said it?**

Yes. Anthony Maggio, Chief Product Officer at Runway, addressed this in Anthropic's Runway case study, which covers Runway Agent and Runway Ads, two products that use Claude as their reasoning layer. His words were: "Teams are saying yes to the even more ambitious ideas, the ones that used to die in the planning meeting because nobody had the time or budget to make them." The remark matches the case study's point that time saved is only part of the change, since a finished piece costs far less to produce and teams can take on work that was previously out of reach.